The header changes in the `anthropic` Python SDK 1.x usually call for no edits when a project leaves 0.x. Only two patterns need attention. The first is one header name spelled in two casings by code that expected both lines to be sent; the case-insensitive merge now keeps the later entry, so a comma-joined value replaces the pair. The second is a `bytes` header value, which raises and needs `.decode()`.